A finance controller at a packaging plant hears that Claude will read ERP data through a window the database administrator opens onto the tables. He asks what risks the company is taking on.

The access ladder in the Claude for Manufacturing plugin names two repercussions of Tier 4, the read-only database view or replica.

First, vendor upgrades change schemas silently. Nothing errors; the query just returns the wrong thing or nothing.

Second, some ERP vendors treat direct schema access as support-voiding, so this route may void the customer's vendor support. The ladder says to ask the customer to confirm their position rather than assuming it, because the commercial risk belongs to the customer. For the controller, that means his company is asked to establish where it stands with its ERP vendor on schema access.